Eight tools cover Postman requests and responses when working through Claude, arranged as four pairs by action. Creation is handled by `createRequest` and `createResponse`, updates by `updateRequest` and `updateResponse`, deletion by `deleteRequest` and `deleteResponse`, and retrieval by `getRequest` and `getResponse`. All eight are listed among the tools of the Postman connector in the Claude marketplace.